**Q: We already have Azure API Management in front of our Foundry resource. How do I make Claude Desktop on 3P go through it instead of calling Foundry directly?**

Set `inferenceFoundryBaseUrl`, labeled **Azure AI Foundry base URL**, to the gateway's base URL with any path included, for example:

```
https://llm-gateway.example.com/foundry
```

That URL replaces the default Microsoft Foundry endpoint in both the Claude tab and the Code tab:

```
https://<resource-name>.services.ai.azure.com/anthropic
```

The key works for Azure API Management or another gateway or proxy, but point it only at one that you operate, since requests carry the credential that the app would send to Foundry. Keep `inferenceFoundryResource` set as well. It is still required, and it should name the resource behind the gateway.